A newly registered organization webhook endpoint (Claude API beta) starts with no history. Any restriction or ban on a user profile that opened before registration, or before Anthropic turned on event delivery for the organization, has no `user_profile.enforcement_action_opened` event, a type whose delivery isn't live in any case. The profile itself still shows the action. To collect these, list your user profiles with `enforcement_status[]=restricted` and `enforcement_status[]=banned`.